`disable-model-invocation: true` in a Claude Code skill's frontmatter is one reason a skill can appear in `/skills` yet never be invoked by Claude. To check, look at the skill's badge in `/skills`: a "user-only" label means Claude won't trigger that skill on its own. The other common cause is a skill description that doesn't match the way you phrase your request.